**Tool set of the Linear connector for Claude**

The Linear connector for Claude lists 22 tools on its Claude marketplace page. A tool here is a named operation, such as `create_issue` or `list_teams`, that the connector offers for working with Linear. The set spans issues, issue statuses, issue labels, comments, cycles, documents, projects, teams and users, and it includes one tool for documentation search, `search_documentation`.